The `approve` function in a Claude Managed Agents (beta) event loop is developer code that settles tool calls paused for approval, which can happen under the `auto` permission policy. It may ask a person or apply the developer's own rule. It should deny when nobody is watching the run, and it should never allow every paused call. In this Anthropic Rust SDK match arm, `Event` aliases `BetaManagedAgentsStreamSessionEvents`, `Permission` aliases `BetaManagedAgentsAgentEvaluatedPermission`, and `confirm` is a helper that sends the allow or deny decision.

```rust
Event::AgentToolUse(call) if call.evaluated_permission == Some(Permission::Ask) => {
    confirm(&call.id, approve(&call.name, &call.input)).await?;
}
```